The outage ended at noon, and Ingrid, an engineering manager, owes the wider company an account. Her team keeps its write-ups in a separate document tool, and she wonders what will end up in Slack.

Once an incident is over, the `incident-postmortem` skill of Anthropic's claude-tag-oncall plugin writes a one-screen summary for people who weren't there. It covers what happened, impact, timeline, why, fix, follow-ups and one chart. A person edits and publishes it.

Where it lands depends on the team. The summary is posted and pinned as the incident's final pinned post, with edits going into that one post in place. When write-ups live elsewhere, such as the team's doc tool or the person's own copy, only a link is posted and nothing is pinned. Ingrid's channel therefore gets the link.